`handleBotNotification` is the example handler for the Zoom Team Chat `bot_notification` webhook in the partner-built Zoom plugin, part of Anthropic's knowledge-work-plugins repository. It hands `cmd`, the user's input after the slash command, to a processing function such as an LLM call, posts the result to the chat with `sendChatbotMessage`, and returns status 200 with `{ success: true }`.

```javascript
async function handleBotNotification(payload, res) {
  const { toJid, cmd, accountId, userName } = payload;
  
  console.log(`${userName} sent: ${cmd}`);
  
  // Process command (e.g., call LLM)
  const response = await processCommand(cmd);
  
  // Send response
  await sendChatbotMessage(toJid, accountId, {
    body: [{ type: 'message', text: response }]
  });
  
  return res.status(200).json({ success: true });
}
```